**Q: Valid values for Status in an MCP SEP file?**

A: There are eight: Draft, In-Review, Accepted, Rejected, Withdrawn, Final, Superseded and Dormant. The list comes from SEP-1850, the Model Context Protocol process proposal (created 2025-11-20) that defines how SEPs, the project's proposal files, are written.

A successful proposal moves `Draft → In-Review → Accepted → Final`. The other four values are additional terminal states. Dormant, for example, is what Core Maintainers may mark a SEP when it finds no sponsor within six months. The value goes in the file's header:

```markdown
- **Status**: In-Review
```

Since SEP-1850 is itself Final and kept as a historical record, any later change to the process won't show up in it.